To predict the charge at the start of a new cycle, an organization counts the seats on its plan when that cycle begins. Taking members off partway through a cycle opens their seats for reassignment to teammates and brings no immediate money back. These rules describe a Claude Team plan that is billed monthly, where each cycle's opening charge follows the number of seats at its beginning.